**Cache diagnostics on the Claude API**

Cache diagnostics is a Claude API feature that helps explain why `cache_read_input_tokens`, the number of tokens read from the prompt cache, dropped between turns. To use it, add a `diagnostics` field to every request, carrying the id of the previous response, or null on the first turn. In Python:

```python
diagnostics={"previous_message_id": previous_response.id}
```

The response then reports what changed since the previous request: the model, the system prompt, the tools or the messages.